At two in the morning, an on-call engineer named Tomasz asks his coding assistant how to restart a failing service. His worry is specific: the answer might rest on a duplicate wiki page, or on one that nobody has reviewed in a long time.

Docsworth, a plugin in the Claude marketplace built for Claude Code, addresses this with an MCP server. According to the Docsworth listing, that server cites only pages meeting two conditions at once. A page must be canonical, and it must be inside its review SLA, the agreed window within which it has to be reviewed. By the listing's description, a canonical page whose review SLA has lapsed would not be cited, and neither would a non-canonical copy. The listing presents this server as part of "Team-owned, verified engineering knowledge for Claude Code."